**Topaz video upscale in QuickDesign: purpose and limits**

QuickDesign's command-line interface lets a person or a Claude Code agent generate images and videos from a terminal. Its skill in the anthropics/claude-plugins-community repository documents a model with the slug `topaz-video-upscale`, listed under the category `video_upscale` with fal as provider and the status post-pipeline. Upscaling means raising a video's resolution after it has been produced, and this model takes 720p or 1080p generation output up to 1080p or 4K. It is priced per second and has an optional 60fps multiplier.

The skill names three situations that call for it. In the first, the final concatenated video is too low in resolution for its delivery channel, as when a 1080p reel goes to a platform that prefers 4K masters. In the second, older or lower-resolution footage needs a cleanup before it is published. In the third, frames dense with text or detail need extra crispness.

Two limits, as the skill describes them, bound what the model can do. It changes resolution and nothing else, so motion blur and camera shake are not corrected, and any motion artifact present in the input remains in the output. It also adds no real detail. The textures it produces are plausible inventions drawn from the neighborhood context. Faces hold up reasonably under this process, according to the skill, but fine product detail such as engraving or the text on a label can come out softer.